**`ReadMcpResourceDirTool` in the TypeScript Agent SDK**

`ReadMcpResourceDirTool` lists the direct children of a directory resource on an MCP (Model Context Protocol) server. The listing isn't recursive, and the tool is usable only against a server that has declared support for directory listing. Its input type is `ReadMcpResourceDirInput`:

```typescript
type ReadMcpResourceDirInput = {
  server: string;
  uri: string;
};
```

Directory listing isn't enabled in every session. When it's off, the call returns an empty `resources` list, and the `error` field reports that directory listing isn't enabled.